Lower technical risk is the mechanism by which modern architectures raise what a company is worth, according to an argument attributed to the Harvard Business Review. The claim links an engineering choice, the architecture of a company's software, to company valuation. Anthropic cites it under "Financial impact" in its Code Modernization Playbook, in the chapter titled "The ROI of code modernization."